Setting `desktopMcpServersListScope` to `"all"` gives the managed MCP allowlist and denylist their widest reach in the Claude desktop app. Both lists apply in local Code tab sessions, and in Chat and Cowork for servers in `claude_desktop_config.json`, though not for desktop extensions. From Claude Desktop v7.37095.0 they apply in SSH sessions too. The key itself requires v6.28899.2 or later. An example `managed-settings.json`:

```json
{
  "allowedMcpServers": [{ "serverName": "tickets" }],
  "desktopMcpServersListScope": "all"
}
```